**After an Agent SDK run with a session store finishes, where does the transcript actually live? Sometimes I find a local file and sometimes I don't.**

It depends on how the run started. With a `SessionStore` attached, the Claude Agent SDK writes transcript entries locally and mirrors them to your external backend, and two cases follow:

- **A fresh session, or a resume when the store has nothing for that session:** the local transcript under your config directory outlives the run, and the store receives a copy. You end up with both.
- **A run resumed from the store:** the local copy is deleted at run end, so the store holds the only durable copy.

The missing files most likely belong to runs resumed from the store. This behavior applies to the TypeScript and Python SDKs alike.